A grant coordinator spent an afternoon working through a budget with the assistant in Excel. To preserve the reasoning, he has been pasting replies one at a time into a blank document.

Claude for M365 can save the conversation to a file for him: he chooses **⋮ > Download Transcript**. The step is worthwhile because chat history is stored on the device, and a Microsoft 365 update on Windows can open the add-in on empty storage where earlier chats are no longer listed.

Two limits apply. The transcript is a record to read, and the file can't be loaded back into the add-in to bring the conversation back. Also, for a long conversation, the file can hold summaries in place of some earlier messages, so it may not contain every exchange word for word.